`audience` and `urls` are the two fields of each `direct.audiences` entry in the `agent_identity` section of the self-hosted Claude Managed Agents settings file. An `audience` is an `https://` URL naming one receiver, the MCP server or gateway that verifies agent tokens. Its `urls` are URL prefixes of the MCP servers that can get a token for it.

```yaml
agent_identity:
  issuer: https://agents.example.com
  key_file: /run/cma-server/agent-identity/signing-key.pem
  direct:
    audiences:
      - audience: https://mcp-gateway.example.com
        urls:
          - https://mcp-gateway.example.com
```

List the receiver's hostname in `mcp.allowed_hostnames` as well.